**Pairing session: upgrading a Ruby worker that calls Claude**

Two developers are moving a background worker to the Anthropic Ruby SDK release for API version `2026-10-21`.

**Dana:** This line now raises `ArgumentError`:

```ruby
Anthropic::Client.new(api_key: api_key, auth_token: auth_token)
```

**Lee:** The client takes at most one of `api_key:`, `auth_token:`, `credentials:` and `config:`. The old version sent the key and ignored your token, so this keeps the behavior:

```ruby
Anthropic::Client.new(api_key: api_key)
```

The platform clients have rules of their own. PHP refuses the equivalent call with `\InvalidArgumentException`, though it used to send both values.

**Dana:** Does the environment still matter?

**Lee:** Once you pass a credential, there is no fallback to environment variables or profiles on disk. A `nil` argument counts as not passed, like `null` in PHP, where an empty string does count and leaves the client without a credential.

**Dana:** And with nothing passed?

**Lee:** The first one found wins: `ANTHROPIC_API_KEY`, `ANTHROPIC_AUTH_TOKEN`, `ANTHROPIC_PROFILE`, the workload identity federation variables, then the active profile on disk. Ruby always had that order. PHP adopted it, having tried the active profile before federation.

**Dana:** Staging has an empty `ANTHROPIC_API_KEY` and a real token.

**Lee:** Ruby now treats an empty key or token variable as unset, so the token is used. Previously the empty key hid the token and everything after it.

**Dana:** Production sets both variables.

**Lee:** With no credential passed, the key is sent and `client.auth_token` is `nil`. `Kernel#warn` writes this to standard error once per process: `Anthropic: ANTHROPIC_API_KEY and ANTHROPIC_AUTH_TOKEN are both set. Using ANTHROPIC_API_KEY.` Unsetting the unused variable silences it. PHP logs that text with `error_log()`.